**Onboarding memo: delegation and advice are separate switches**

To new teammates working on our Claude Managed Agents (beta) setup:

The `multiagent` block of an agent holds three members that are easy to confuse. `subagents` and `workflows` hand work to other agents. `advisor` names a model that the session's primary thread consults for guidance. Please keep the following points in mind.

First, the advisor is not a teammate of the roster agents. Do not place it in `subagents.predefined_agents` or `workflows.predefined_agents`. A coordinator prompt that says "find the advisor with `list_agents` and message it with `send_to_agent`" cannot work, as the first tool does not show the advisor and the second cannot reach it. Prompts for roster agents should not mention consulting it either, because that ability belongs to the primary thread alone.

Second, enabling an advisor does not turn delegation off, and the advisor needs no roster in order to work. With the `multiagent_20261001` type, both delegation members start out on. An agent meant to take advice and do everything itself disables them explicitly, as in this Python SDK call:

```python
client.beta.agents.create(
    name="Backend engineer",
    model="claude-sonnet-5-6",
    system="You implement backend features end to end.",
    multiagent={
        "type": "multiagent_20261001",
        "advisor": {"type": "enabled", "model": "claude-opus-5-6"},
        "subagents": {"type": "disabled"},
        "workflows": {"type": "disabled"},
    },
)
```

Third, a consultation looks different from a delegation on the event stream. Delegating a task produces `agent.thread_message_sent` on the primary stream. Consulting the advisor produces neither that event nor `agent.tool_use`. Filter on the string `anthropic.advisor`, which appears in `agent_name` on thread lifecycle events and in `from_agent_name` on the `agent.thread_message_received` event that brings the advice to the primary thread.